**Is the Claude Console the single place to sign up for Enterprise Frontier Safeguards, whatever cloud we run on?**

No, each platform has its own route to Enterprise Frontier Safeguards (EFS), the beta Zero Data Retention offering for eligible organizations:

- On Claude Platform, access runs through the Programs page in the Claude Console.
- On Amazon Bedrock, you get access through AWS.
- On Claude Models on Google Cloud (Google managed), you get access through your Anthropic account team.

With a Business Associate Agreement with Anthropic, EFS is not currently available on Amazon Bedrock or on Claude Models on Google Cloud (Google managed). If your goal is to offer EFS to your own customers, that follows a separate path from getting it for your organization's own use.